**Got into Anthropic's Model Safety Bug Bounty Program. I was going to set up the Claude Console with my personal Gmail. Fine?**

No. The Program requires you to create your Claude Console account with your @wearehackerone.com email alias, so sign up with that address and not a personal one. This is a stated requirement for participants in Anthropic's Model Safety Bug Bounty Program, which is run through HackerOne and invites accepted applicants on that platform. Two other conditions apply to your participation: you must sign a non-disclosure agreement to join, and the free model alias that Anthropic provides for testing may be used only for authorized red-teaming activities.